Copy.ai co-founder Chris Lu said in Anthropic's case study that "security and responsible AI were first and foremost" when the go-to-market AI platform chose its AI technology. He tied this to the trust that clients place in Copy.ai by putting their brand information into its systems. According to Lu, whose company was then using Claude 3 models, Claude's features had "consistently exceeded our expectations."